Research into what engineers and product builders need from AI adoption, what concerns them about it and what they hope to achieve informs the Claude Academy course AI Fluency for Builders. Two organizations made the course together. One is Anthropic. The other is a nonprofit that is reprogramming computer science education with the aim of creating the first AI-native generation of builders, and its name is CodePath.